Imagine reopening a Claude Code session and seeing the whole conversation intact, while the long test run that had been going in the background has vanished. This is how a cloud session behaves once it has stopped for inactivity. The session's cloud VM gets reclaimed at that point, taking unfinished background work with it, and only the conversation history comes back on reopening.